An absent `tool_changes` field on a `compaction` block (the summary block under the Claude API's compact-2026-09-04 beta) has two possible causes: the summarized messages held no tool block, or the server did not record the changes. In these cases the field is left out and is never `[]`. The request's `tools` then apply after the summary. A caller that still needs the changes sends them itself, in a `role: "system"` message after the block.